A pet boarding chain's developer wrote a keyword router that guesses which procedures to paste into each request: feeding schedules, grooming notes or pickup rules. It often guesses too broadly, and the staff assistant on `claude-haiku-4-5-20251001` receives pages it has no use for.

Agent Skills handles the staging through a design called progressive disclosure. Each Skill is a directory, and its content loads in three stages:

1. **Metadata** loads at startup: the `name` and `description`, about 100 tokens per Skill.
2. **Instructions**, the `SKILL.md` body (under 5k tokens), load when a request matches the description and triggers the Skill.
3. **Bundled resources** load as needed and cost nothing until accessed.

Only relevant content occupies the context window at any given time. If each procedure becomes a Skill, a grooming question brings in the grooming instructions, while the feeding and pickup Skills remain a name and description each.